**`await runner` in the TypeScript SDK**

In Anthropic's TypeScript SDK, `await runner` resolves to Claude's final message when `runner` is the object returned by `client.beta.messages.toolRunner`. That object is the tool runner, a beta helper that executes tools and relays their results to Claude in a loop. No extra method call is needed. The example uses `claude-opus-5-6` and assumes that `getWeatherTool` and `calculateSumTool` were defined earlier.

```typescript
const client = new Anthropic();
// ...
const runner = client.beta.messages.toolRunner({
  model: "claude-opus-5-6",
  max_tokens: 1024,
  tools: [getWeatherTool, calculateSumTool],
  messages: [{ role: "user", content: "Weather in Cairo, and 61 + 9, please." }]
});

const finalMessage = await runner;
```